**Placement of a late result (async tools, Claude Messages API)**

A late result is a `tool_result` sent for a call that was earlier answered with `status: "running"`. Where it goes depends on Claude's last response. After a response with tool calls, it goes in the `user` message that answers those calls. After a response that ended the turn, it can be the whole message, unless that response was empty.